Suppose a Claude Code plugin marketplace calls itself `_internal` in the `name` field of its `marketplace.json`. A leading underscore cannot begin the marketplace half of a plugin id (`plugin@marketplace`), so from v2.1.295 Claude Code declines the add and nothing gets registered. Whoever owns the marketplace has to pick a valid name such as `internal-tools`, after which it can be added again; people using someone else's marketplace need to request that change from the owner. The refusal reads `Cannot add marketplace "<name>": Claude Code cannot install plugins from a marketplace with this name`.